Content mode is on, yet the span for a streamed Claude call shows no response: the way the stream was read is the thing to check. Content mode, enabled for example with `ANTHROPIC_OPEN_TELEMETRY_TRACES_CONTENT_MODE=content`, tells the Anthropic SDK to record prompts and responses in OpenTelemetry spans. For streams, the response is recorded only if one particular method does the reading. Rust code uses `create_stream(params).accumulate()`, PHP uses `messages->createStream()`, C# uses `Messages.CreateStreaming()`, Java uses `messages().createStreaming()`, and Go uses `Messages.NewStreaming()`. The method's general name is `messages.stream()`.